Claude Opus 5's output ceiling depends on which API carries the request. The synchronous Messages API allows 128K output tokens. The Message Batches API allows up to 300K output tokens, a beta capability that applies when the request includes this beta header value:

```
output-300k-2026-03-24
```

The 300K figure is tied to batch processing with that header, so it is not the limit for a regular synchronous call to `claude-opus-5`.